`max_jwt_lifetime_seconds` and `token_lifetime_seconds` sit on different resources in Anthropic's Workload Identity Federation and control different tokens. The first belongs to the federation issuer, the record for a Microsoft Entra tenant, and limits how long-lived an incoming Entra token may be. The second belongs to the federation rule, which matches token claims to a service account, and sets the lifetime of the Anthropic access token that the exchange hands back. The example rule for an Azure managed identity uses `600` seconds. An Anthropic SDK refreshes that access token for you.